Early in each session, a tabletop game-master app calls its own `load_rulebook` tool, then rolls dice and looks up monsters hundreds of times. The developer's workaround for automatic trimming is to reload the rules every few turns, because the oldest tool interactions are removed first.

A cleaner fix is the `exclude_tools` option of tool result clearing (`clear_tool_uses_20250919`), a strategy of Claude API context editing, which is in beta under the header `context-management-2025-06-27`. It takes a list of tool names whose tool uses and results are never cleared. By default no tool is excluded.

```python
context_management={
    "edits": [
        {
            "type": "clear_tool_uses_20250919",
            "exclude_tools": ["load_rulebook"],
        }
    ]
}
```

In this Python request argument, old dice rolls and monster lookups remain eligible for clearing while the rulebook stays. Excluded results keep occupying context, so the list is best reserved for important material.